**How to tell a block has ended, and how to tell the stream has ended**

Two kinds of ending occur in a streamed Claude Messages API response. An individual content block finishes with `content_block_stop`, after its `content_block_start` and at least one `content_block_delta`; more blocks may follow. The stream as a whole finishes later. Once the blocks are done, one or more `message_delta` events report top-level changes to the final `Message`, and then comes the last event, `message_stop`. All of this is preceded by the first event, `message_start`, carrying a `Message` with empty `content`.